Sandbox and code-execution activity is not measured in HTTP calls in Claude Enterprise per-user usage data. For those events the count is of execution spans, and the rows show up with `product: null`. On other rows the same number is a tally of API requests within the row's scope, and it may be null. The field in question is `requests`, returned by the legacy `GET /v1/organizations/analytics/user_usage_report` endpoint to API keys that have the `read:analytics` scope.